The `Authorization` and `X-Relay-*` headers must reach Anthropic unchanged when a forward proxy inspects the traffic of a Claude Enterprise MCP tunnel client. The rule applies to `elm.relay.anthropic.com` and `maple.relay.anthropic.com` under the choice to inspect all connections. Because the tunnel client connects to those hostnames over WebSocket, the forward proxy must also allow the WebSocket upgrade over HTTP/1.1.